Without past usage records, the cache-read figures of a Claude API application have to be produced on the spot. A developer can generate them by sending a single request, repeating it unchanged, and looking at `cache_read_input_tokens` on the repeat. Two costs come with that measurement: the tokens are real and billed, and any tools belonging to the project may actually run. The scratch script that carries out this two-request measurement of prompt caching is known as a cache probe.